**Q: First time doing this! The m5-onboard flash is waiting for "download mode" on my Cardputer. How do I get it there, and can't software do it?**

Software can't. The m5-onboard skill in the cwc-makers plugin states that on native-USB boards such as the Cardputer, the flash stage cannot proceed without a manual button press. On the back of the device:

1. Press and hold the G0 button.
2. While still holding G0, briefly press and release RST.
3. Keep holding G0 for about one more second, then release it.

A fully dark screen means download mode is active. If the device reboots into UIFlow instead, G0 was released too early, so try again and hold it longer.